**`mcp-oauth-validate` in the Sentry triage quickstart**

`mcp-oauth-validate` is the probe that `oauth_setup.py` runs right after creating the `mcp_oauth` vault credential in Anthropic's Sentry triage quickstart for Claude Managed Agents. It is there because the earlier steps give no warning: the OAuth consent completes and the credential saves even for an organization that will reject the token. The probe catches that problem when it can, which is not a guarantee that it always will.